**From 6.86 seconds to 3.66 seconds on a 187,000-token prompt**

Asking `claude-sonnet-4-5` for the title of Pride and Prejudice, with the roughly 187,000-token novel in the prompt, took 6.86s when nothing was cached and 3.66s when the book was already stored, a 1.9x speedup. Between those two runs came a 5.96s call that wrote the book into storage. These figures were recorded in the Claude Cookbook tutorial of August 14, 2024, and the feature behind the difference is Claude API prompt caching, switched on by adding `"cache_control": {"type": "ephemeral"}` to the book's text block.